**Q: If my ads get plenty of clicks but few conversions, I'd look at the landing page rather than the ad. Does the performance-report skill in Anthropic's marketing plugin read the numbers that way too?**

Its definitions support that reading. According to the skill, in the knowledge-work-plugins repository, paid click-through rate (CTR, clicks / impressions) reflects ad creative and targeting relevance, while conversion rate (conversions / clicks) reflects landing page and offer effectiveness. So the offer belongs on your checklist alongside the page. Two cost metrics cover different stages: cost per mille (CPM), the cost per 1,000 impressions, reflects awareness cost efficiency, and cost per acquisition (CPA), total spend / conversions, reflects full-funnel cost efficiency.